One red line has a dental-supply distributor's on-call developer halfway into an urgent message to the network team. After routing the company's MCP tunnel in Claude Enterprise through an HTTP forward proxy, the tunnel client's `doctor` command printed an `auth` line beginning with `FAIL` for a `relay.anthropic.com` hostname. The `auth` check is the part of `doctor` that tests the connection.

Before sending the message, run the same command once more. A deployment at Anthropic can cause a brief failure, so a single `FAIL` may have nothing to do with the proxy. On Docker Compose, in the deployment directory:

```bash
docker compose exec tunnel-client /tunnel-client doctor --config /etc/tunnel-client/config.yaml
```

If `FAIL` appears again, check the forward proxy's address and its settings, and look up the message among the tunnel client errors. After fixing the cause, rerun `doctor` and look for `OK` on both hostnames' `auth` lines.